`strictKnownMarketplaces` and `blockedMarketplaces` are the allowlist and blocklist that limit which Git repositories a Claude organization's plugin marketplaces come from. An Owner sets them under **Managed settings** at **Organization settings > Claude Code**. On Claude Enterprise, an organization that uses group configurations has to put these lists in every group configuration and also in the catch-all.